**Q: I bank with OnePay. Is there any way to ask Claude about my accounts instead of digging through the app?**

Yes. The Claude marketplace lists a OnePay integration at claude.com/marketplace/plugins/onepay, with an "Add to Claude" button. Its tagline is "Get answers about your OnePay accounts from Claude." The integration connects Claude to your OnePay accounts, and the listing describes the purpose as helping you better understand your finances. Once OnePay is connected, you can put questions about those accounts to Claude and get answers drawn from your own OnePay data.